**Q: I just found a charts file in the claude-tag-oncall plugin. What does it actually define?**

That file is `references/charts.md` in Anthropic's claude-tag-oncall plugin, which lives in the GitHub repository anthropics/claude-tag-plugins. It fixes the shapes of three figures that oncall work keeps needing. The time chart shows where the wall-clock time of one thing with an id went, and it carries a verdict of stalled, slowed down or just long. The volume graph plots one metric over time as a rate, with the incident window and the threshold marked. The ingress/egress graph compares traffic in and out at each boundary, with a source→destination breakdown of the change. The file defines chart shapes only. The data comes from whatever the session can read.